Edits to tracked files that have not been committed yet may be uploaded when a local branch is reviewed with one of Claude Code's review commands. A statement saying so was put in front of users in release 2.1.283 (September 25, 2026). It was added to the launch dialog of that command, `/ultrareview`.